**Worked Example: Scopes for a Zoom Administration Tool**

Suppose a developer plans a Zoom tool that maintains role definitions, reads survey results and manages calendar ACL (access control list) rules, and wants `:admin` scopes throughout. The granular scopes reference in the Zoom plugin for Claude, from Anthropic's knowledge-work-plugins repository, gives the OAuth permission string for each endpoint.

For roles, the tool calls Create a role, Get role information, Update role information, Delete a role and List roles. The reference lists each in plain, `:admin` and `:master` form, so the `:admin` versions are available:

```
role:write:role:admin
role:read:role:admin
role:update:role:admin
role:delete:role:admin
role:read:list_roles:admin
```

For surveys, Survey Management offers four endpoints, all reads: Get surveys, Get survey info, Get survey instances and Get survey answers. They are listed only with `:admin` and `:master`, never unsuffixed:

```
survey_management:read:list_surveys:admin
survey_management:read:survey:admin
survey_management:read:list_survey_instances:admin
survey_management:read:list_survey_answers:admin
```

For ACL rules, Zoom Calendar has endpoints to create, get, update and delete a rule and to list a calendar's rules. Each is listed with a plain scope and an `:admin` variant:

```
calendar:write:acl:admin
calendar:read:acl:admin
calendar:update:acl:admin
calendar:delete:acl:admin
calendar:read:list_acl:admin
```

All fourteen endpoints have an `:admin` scope. A plan built on `:master` would cover roles and surveys but not the ACL endpoints, which show no such variant, and a plan built on unsuffixed scopes would cover roles and ACL rules but miss the survey endpoints.